**When is it worth talking to Anthropic Sales instead of just buying Claude Enterprise online?**

Three needs call for it. Contact Anthropic's Sales team at claude.com/contact-sales to set up a sales-assisted Claude Enterprise plan if your organization needs invoicing as a payment method, wants dedicated customer success management, or has to pay in a currency other than USD. The online self-serve plan accepts USD only, by card or ACH bank transfer. Keep the seat minimums in mind as you decide: sales-assisted plans start at 50 seats, while self-serve starts at 20. Features and seat pricing are the same on both, so neither is a reason to choose one over the other.